A tool call to a Model Context Protocol (MCP) server over the StreamableHTTP transport can be answered with a stream of SSE (Server-Sent Events) messages as the tool runs, or with nothing but the final result in plain JSON. The second form leaves out intermediate progress messages and the log statements from execution, because the response to the POST request is no longer streamed. A Python server switches to it through the `json_response` flag of the `FastMCP` constructor:

```python
mcp = FastMCP(json_response=True)
```